**Q: One of our exports has times with no zone on them. I believe Claude for Manufacturing won't just assume a zone when passing those between skills. Is that so?**

That is correct. In the plugin's handoff contracts, which define the data one skill emits and another consumes, every timestamp carries its time zone. No naive timestamp, meaning one without a zone, crosses a contract boundary. A producer skill reading a naive source first resolves it against the source clock declarations in the `## Plant context` block. Where it cannot resolve the time that way, it emits the field as unresolved rather than assumed. Time handling is defined in `skills/onboarding/reference/time-config.md`.